A university librarian is building a question tool over several long technical reports. He needs it to land on exactly the right report and is unsure how to organize retrieval.

Summary Indexed Documents fits his case. It is an approach to retrieval-augmented generation (RAG, fetching relevant material for a language model to answer from) described in the Claude Cookbook guide "Summarization with Claude". It operates at the document level and excels when documents are large or precise retrieval is crucial.

Three pieces make it work. Each report first gets a concise summary, and all the summaries should fit within the model's context window. A model then scores how relevant each summary is to the question. Optionally, reranking refines and compresses the top results. The query is answered after that, with the most relevant information in front of Claude.